On Monday a backend developer opens the weekly vulnerability results for his service and sees three items: one he believes is not a real problem, one small bug, and one flawed pattern that several services share. Anthropic's AI-native SDLC playbook advises how to handle each kind of Claude Security finding.

He triages with each finding's confidence rating in hand. The first he dismisses with a reason, so the dismissal is recorded and the same finding does not return as new on the next run. The small bug is a bounded finding: he opens the suggested patch in Claude Code on the Web, reviews it and sends it through the PR review gate. The agent that proposed the fix has no route to approve it. The shared pattern, like an architectural weakness, is wider than one patch, so it is written up as `intent.md` and started at Stage 1: Plan.